**One change at a time for a piano tuner's scheduler**

A piano-tuning business runs its appointment agent on `claude-haiku-4-5-20251001` in a hand-written Messages API loop. The developer wants to drop the loop but keep the model, so that any change in behavior has only one possible cause.

That works, because Claude Managed Agents (beta, header `managed-agents-2026-04-01`) supports the model. Its 4-series list has six entries: `claude-opus-4-8`, `claude-opus-4-7`, `claude-opus-4-6`, `claude-opus-4-5-20251101`, `claude-sonnet-4-6` and `claude-haiku-4-5-20251001`. Two of the IDs carry a date suffix, and four do not.

After the move, the ID is set on the agent definition instead of on each request. In Python:

```python
agent = client.beta.agents.create(
    name="Tuning Scheduler",
    model="claude-haiku-4-5-20251001",
    tools=[{"type": "agent_toolset_20260401"}],
)
```

Managed Agents also supports 5-series models, and an existing agent can be moved to a new model as a separate step.